A newly hired staff accountant has been told to sort out how the company's crypto is costed in TRES Finance. He does not yet know what to ask for, so his request to Claude is broad.

The tres-cost-basis skill in the TRES Finance plugin for Claude Code expects this, noting that many users arrive with a general question like "help me with cost basis". In that case it tells Claude to run its three steps and then show results.

Step 1 authenticates by calling `get_viewer` and confirms the organization name if it is ambiguous. Step 2 checks that a strategy, the costing method such as FIFO or LIFO, is defined, and asks him to choose if none is. Step 3 checks the calculation status and runs the calculation, either directly on a first run or once he confirms. Per-asset results and financial issues follow when it finishes.